**Giving a tutoring assistant a new ability**

A math teacher named Odile builds a homework helper on Claude. She wants it to compute numeric answers accurately by running code, and until now she has been checking the results by hand on a calculator.

What she wants is an additional capability for Claude, and in the Model Context Protocol (MCP) that is the job of tools. Tools are functions that Claude itself chooses to call, and they are the primitive to use whenever the goal is to extend what Claude can do.

A simple case shows the pattern. Asked to calculate the square root of 3 using JavaScript, Claude automatically decides to use a JavaScript execution tool to give an accurate answer. Odile makes such a tool available through her MCP server, and Claude decides for itself when a student's question calls for it.